Finding out who sent a flagged message is part of investigating a Safety Case in the Enterprise Frontier Safeguards beta. Requests made before you begin logging won't be in your logs, which is a reason to begin soon, and Transcripts worth keeping must be saved before they expire. Two identifiers help with tracing. Anthropic recommends recording your own user ID beside each Messages API response's `id`, which looks like `msg_...`. An opaque ID can also be returned to you in the Transcript if you send it as `metadata.user_id`.